Two tickets land on the same day for a Rust back-office tool at a courier company. One asks for administrative calls against the company's Claude account. The other asks for tests that run without contacting Claude. The project was set up with a plain `cargo add anthropic`, which covers neither.

Anthropic's Rust SDK (in beta) places both behind Cargo features, which are optional parts of a crate that a project switches on. The `admin` feature enables the Admin API, and the `test-util` feature supplies the mock client:

```bash
cargo add anthropic --features admin
cargo add --dev anthropic --features test-util
```

The second command carries `--dev` because the mock is for tests, so it goes in as a dev dependency. The Admin API command is run in addition to the normal installation.